Before approving a rebuild, a bank's endpoint engineer wants to look at the Claude Office add-in's local data on a Windows machine with his own eyes, using nothing but the file browser.

He pastes this path into File Explorer:

```
%LOCALAPPDATA%\Microsoft\Office\16.0\Wef\webview2
```

From there he opens `<account>\2\[n]\EBWebView\Default\IndexedDB\`, where `<account>` is the folder for the signed-in Office account. The folders inside are named after the origin, meaning the scheme, host and port that the add-in is served from. One example is `https_pivot.claude.ai_0.indexeddb.leveldb`.

The embedded browser that Office uses on Windows, WebView2, gives IndexedDB storage to a page's origin, which is why the folders carry origin names. These paths are documented in the claude-for-msft-365-install plugin's export guide.